**A late fix that fails the token match**

A Claude Fable 5 request with no thinking setting is declined, and the developer retries on `claude-opus-4-8` with a fallback credit token. Leaving the body as it is means that Claude Opus 4.8 answers without thinking. Adding a thinking setting at this point makes the retry differ from the refused request, and the token's match fails. Avoiding both outcomes requires a change earlier in the flow: the original request must already include `thinking: {"type": "adaptive"}`, and the retry repeats it.